**Send Events: the 200 response to an MCP elicitation answer (Amazon Bedrock)**

Send Events, the beta Managed Agents endpoint on Amazon Bedrock, can return a 200 response for a `user.mcp_elicitation_response` event that the service did not apply. The service applies only the first answer to an `agent.mcp_elicitation` event. On a session that accepts events, a repeated answer gets a 200 response, and so does an answer sent after the call has ended.